**Refactoring idea: one shared enum of event names for both my SSE consumer and my webhook receiver in Claude Managed Agents. Any objection?**

Yes, keep two sets. The `data.type` values in webhook payloads are a separate namespace from the event types on the server-sent events (SSE) stream, and related names differ:

| Webhook `data.type` | SSE event type |
|---|---|
| `session.status_idled` | `session.status_idle` |
| `session.outcome_evaluation_ended` | `span.outcome_evaluation_end` |

The first pair differs by one letter, and the second differs in both prefix and ending. A webhook handler that compares `data.type` with an SSE constant such as `span.outcome_evaluation_end` won't match the delivery it is waiting for. Define webhook constants on their own and leave the SSE ones in the stream code.